**Get Plugin (Claude API)**

Get Plugin is the read operation for a single Plugin in the organization Plugins resource of the Claude API. It retrieves one Plugin by its ID, which the caller places in the `{plugin_id}` segment of the path. The method is GET.

```
GET /v1/organizations/plugins/{plugin_id}
```

Update Plugin and Delete Plugin share this path but use the POST and DELETE methods.